None of Claude's calls to Salesforce carry a token, although a charity's fundraising team stored a valid signing key. The developer had allowed only the server that hands out tokens.

The wrong host was listed. With an `oauth2_jwt_bearer` credential in a Claude Tag Bundle, Claude Tag itself calls the token endpoint to swap a signed JSON Web Token for an access token. Claude never makes that call, so `allowed_hosts`, the list of hosts that get the credential, can omit the token endpoint's host.

What must be there is the instance host. When a token response includes an `instance_url`, and Salesforce's responses do, the access token is sent only to the host in that URL. Without that host in `allowed_hosts`, no request receives the token. Adding it counts as widening the credential, so resend `private_key` with the update. The Claude Tag API is a beta for Claude Enterprise organizations only.